Priyanka maintains an internal catalog of the published Claude artifacts that her design studio uses. A few entries point to pages that no longer exist, and she has been deleting stale rows by clicking through every link.

The Compliance API activity feed can identify those rows for her. It records a `claude_published_artifact_deleted` activity when a published artifact is deleted or unpublished, whether by its creator, by an organization admin, through the Compliance API, or by Anthropic. The string field `claude_published_artifact_id` names the affected artifact.

```
GET /v1/compliance/activities?activity_types[]=claude_published_artifact_deleted
```

Her script reads `claude_published_artifact_id` from each item in `data` and removes the matching catalog row. It should tolerate repeats, because one artifact can have more than one of these activities, such as when its deletion is retried. It should also keep paging until `has_more` is `false`.